A script that has to run on interpreters released before Python 3.10 can still handle all four outcomes of Claude API batch requests, using a chain of `if/elif` comparisons on `result.result.type`. The chain stands in for `match/case`, which needs Python 3.10 or later. This version reads Message Batches API results through the Anthropic Python SDK, where `batch_id` is the batch's `id`.

```python
import anthropic

client = anthropic.Anthropic()

for result in client.messages.batches.results(batch_id):
    kind = result.result.type
    if kind == "succeeded":
        print(result.custom_id, "succeeded")
    elif kind == "errored":
        print(result.custom_id, "errored")
    elif kind == "canceled":
        print(result.custom_id, "canceled")
    elif kind == "expired":
        print(result.custom_id, "expired, resubmit")
```